**Architecture decision record: no app-side usage cutoff built on Console figures**

**Status:** proposal rejected.

**Context.** Our app uses linked billing in Claude Platform OAuth (a Beta Service, so behavior can change), where a customer links their Claude organization and pays for requests that we send on their behalf. A proposal suggested watching each customer's numbers on the Claude Console User profiles page and halting their traffic at an amount that we choose. It also suggested skipping billing-error handling for any profile whose status is `connected`.

**Decision.** We do neither.

**Reasons against the cutoff.**

1. These figures aren't to be used for stopping a customer at a limit that the app owner picks. The customer's own spend caps limit that customer's usage.
2. The numbers trail reality. The page refreshes about once an hour, and a single request can need a few hours to show up, so a cutoff would act on stale data.
3. The money column measures something else. **Your spend** is our own cost for a profile's requests, before Anthropic applies any credits. A request that the customer pays for raises **Requests** and **Tokens** and leaves **Your spend** unchanged.
4. The amount that the customer paid, and the customer's rates, aren't displayed on the page at all.

**Reason against trusting the status.** `GET /v1/user_profiles/{id}` returns `connection_status.type`, and `connected` tells us that a connection to our app is active. It makes no promise that a given request will bill the customer.

**Consequences.** Every request that bills a customer handles the `403` codes and the two `402` billing errors, whatever a status check returned earlier. Customers who ask us for a usage ceiling are pointed to their own spend caps. The User profiles page stays a tool for reviewing past usage.